**Q: Is there a Claude plugin for businesses that message customers on WhatsApp?**

Yes. WhatsApp Business Skills is a plugin by Automations.app, listed in the Claude marketplace, and its stated purpose is planning and optimizing WhatsApp Business messaging. The plugin bundles several skills, each aimed at one area of that work. According to its listing, those skills cover Cloud API readiness, templates, opt-in, customer support, WhatsApp Flows, click-to-WhatsApp ads, ecommerce, reporting and deliverability. Among the skills that the listing names individually are `whatsapp-campaign-reporting`, `whatsapp-flows-design` and `whatsapp-cloud-api-readiness`. The marketplace page offers an "Add to Claude" button for the plugin.